A Claude Enterprise organization that wants its desktop Cowork sessions under its Business Associate Agreement (BAA) with Anthropic needs two things in place. Its version of the BAA must have been accepted after 12/2/25, and the HIPAA configuration, an organization setting, must be applied to Claude Code (local mode) and Cowork (local mode). With both met, Cowork in Claude Desktop counts as an Eligible Service. Lacking the configuration, it remains usable while falling outside BAA coverage.